To check how robust a planned sample size is, the calculation is repeated under changed assumptions: an effect 20% smaller, an effect 20% larger, and a standard deviation 20% higher, which means multiplying by 0.8, 1.2 and 1.2. Every scenario yields a new number of participants per arm. A substantial gap between the real effect size or variance and the assumed values could still leave the study underpowered or overpowered. The clinical-trial-protocol skill from anthropics/healthcare writes these scenarios and that warning into Section 9.2.